A developer building a front-desk assistant for a dental clinic has a Python function that returns the current date and time. She wants Claude to be able to ask for that function when a patient's question depends on it, but her requests only ever send messages.

Tool use in the Messages API fits this goal. Claude can use tools when the request includes a `tools` parameter in `client.messages.create()`. That parameter takes a list of JSON schemas, each describing a function that Claude can call. She passes the schema describing her function, not the Python function itself:

```python
response = client.messages.create(
    model=model,
    max_tokens=1000,
    messages=messages,
    tools=[get_current_datetime_schema],
)
```

Here `get_current_datetime_schema` is the JSON schema for her `get_current_datetime` function, `model` holds the model name, and `messages` is the conversation list. Because `tools` is a list, a single schema still goes inside brackets.